Some events occur commonly in a study population, such as expected ones, and a trial may choose not to send them through its standard reporting process. Where that applies, the protocol should list them and explain how they will be recorded and monitored. The FDA clinical protocol template in Anthropic's clinical-trial-protocol skill gives this instruction in Section 8.3.5 (Adverse Event Reporting) and calls such events disease-related events, or DREs.